Dataiku Headless is a plugin that appears in the Claude plugin marketplace on claude.com. Dataiku is its maker, and the listing carries the label "Anthropic verified". The plugin connects an agent to Dataiku, both for inspecting things such as projects and datasets and for building project-level assets through Dataiku Cobuild.